**On-call runbook: rule out the unreadable turns before blaming the prompt**

Use this runbook when a service on the Claude Messages API shows few prompt cache reads and already sends the cache diagnostics object, `diagnostics`, on every turn. Two response fields matter. `diagnostics` reports whether the request changed from the one named in `previous_message_id`. `usage.cache_read_input_tokens` reports whether the cache hit. Pair them only if the turn survives steps 1 to 3.

1. **Was `previous_message_id` sent as `null`?** Stop here. An opening turn has nothing to compare, so `diagnostics` always comes back `null`. Zero cache reads are normal on this turn as well, since the cache is being written.
2. **Is `diagnostics` equal to `{"cache_miss_reason": null}`?** The comparison had not finished when the response was sent. Draw no conclusion from the token count, and look at the following turn.
3. **Is `cache_miss_reason.type` either `previous_message_not_found` or `unavailable`?** The API produced no comparison, so there is no verdict to set beside the cache read count.
4. **Are reads low or zero, with a `*_changed` type?** The request differs from the previous one. Fix the part that `type` names: `model_changed`, `system_changed`, `tools_changed` or `messages_changed`. Only the earliest divergence is reported, so another may surface after the fix.
5. **Are reads low or zero, with `diagnostics: null`?** The two requests match, yet no cache entry existed to read from. No change was found, so there is no divergence to hunt for.

When you hand the incident over, record the step number, the response `id` and the `previous_message_id` that was sent.